# Glossary: sensitivity label terms in Inference hooks file checks

The terms below come up when a Claude Enterprise organization uses Inference hooks file checks, a beta capability, to screen uploads by label.

**AI security server.** The organization's own HTTPS endpoint, which returns allow or deny verdicts.

**File frame.** What Anthropic sends that server for each file that a file check covers, while **Check files** and **Enforce verdicts** are on.

**`sensitivity_labels.type`.** The frame's report on reading Microsoft Purview Information Protection labels. It gives one of the four answers defined next. A server that meets any other value should treat it as `not_checked`.

**`found`.** The `labels` list holds the labels that Anthropic located.

**`unreadable`.** The file is able to carry a label, yet Anthropic failed to read one. A rule must specify its verdict for this answer.

**`not_applicable`.** The file is of a kind that Anthropic doesn't read labels from.

**`not_checked`.** No read took place, or it didn't complete. This answer also needs an explicit verdict. A deny occasionally blocks harmless files, given that reads can be skipped, run slowly or fail. An allow lets labeled files pass on those same occasions.

**Pause.** A period when Anthropic suspends label reads, which are part of the beta. Files that can hold a label report `not_checked` throughout, so the verdict chosen for that answer governs them.

**`label_id`.** The value in each `labels` entry that a rule compares with the GUIDs it blocks.

**Sublabel.** An entry that a blocklist must include individually, because a file names only the label applied to it. Microsoft's [Create and configure sensitivity labels and their policies](https://learn.microsoft.com/purview/create-sensitivity-labels) explains how to list labels.